**Q: Will `ant apply` look up my vault's ID for a deployment the way it does for the agent?**

It won't. In a Claude Managed Agents deployment file, `agent` and `environment_id` accept relative paths that Anthropic's `ant apply` resolves, but `vault_ids` takes `vlt_...` IDs and no paths. You need two passes. Apply the vault, then read its ID from `claude-lock.json`, where each `resources` key is the file's path as the plan prints it:

```sh
ant apply vaults/team.yaml
jq -r '.resources["./vaults/team.yaml"].id' claude-lock.json
```

Copy that value into the deployment's frontmatter and apply the deployment:

```yaml
agent: ../agents/summarizer.md
environment_id: ../environments/cloud.yaml
vault_ids: [vlt_...]
```